# Timeline: subtitling two lectures with async tools on the Claude Messages API

A course-publishing app has a `transcribe` tool that always takes minutes. Its definition says nothing about being async, because no such marker exists; the application decides call by call. This app answers every `transcribe` call with a running result. It could instead do so only when the tool is unfinished after a few seconds, or define an input such as `run_in_background` and let Claude choose. The wait tool (`wait_20261101`) is in `tools` from the first request.

**0:00.** Claude calls `transcribe` twice. One message answers both:

```json
[
  { "type": "tool_result", "tool_use_id": "toolu_31", "status": "running", "content": "Transcription tr-7 is still running." },
  { "type": "tool_result", "tool_use_id": "toolu_32", "status": "running", "content": "Transcription tr-8 is still running." }
]
```

Each block is short, states that work continues and names its job. No partial transcript appears: lecture text comes from outside the app's control, and content resembling a final outcome can lead Claude to treat the call as done.

**0:05.** Claude calls only `wait` (`toolu_33`), and the app leaves it unanswered.

**3:20.** Job `tr-8` finishes first. The next `user` message carries the wait answer and the late result together:

```json
[
  { "type": "tool_result", "tool_use_id": "toolu_33", "content": "A result arrived." },
  { "type": "tool_result", "tool_use_id": "toolu_32", "content": "tr-8 finished: 640 subtitle lines written." }
]
```

The wait answer is an ordinary result. It can't have `status: "running"`, even though `tr-7` is still going. Its text is Anthropic's recommended wording whenever a late result is present, and it would be identical if `tr-8` had sent only a running update. The API doesn't check the text. Repeating `tr-8` in the output can help Claude tell the two jobs apart.